**How to ask a Claude Managed Agents session a question with curl**

This procedure uses raw HTTP with no SDK. It assumes that a session already exists and that its ID is in `$SESSION_ID`. Claude Managed Agents is reached through the beta header `managed-agents-2026-04-01`.

**Step 1: define the headers.** The same four headers serve both requests below.

```bash
HEADERS=(
  -H "Content-Type: application/json"
  -H "x-api-key: $ANTHROPIC_API_KEY"
  -H "anthropic-version: 2026-10-21"
  -H "anthropic-beta: managed-agents-2026-04-01"
)
```

**Step 2: post the question.** A message to the agent is an event of type `user.message`. It goes inside an `events` array, and its text goes inside a `content` array of blocks.

```bash
curl -X POST https://api.anthropic.com/v1/sessions/$SESSION_ID/events \
  "${HEADERS[@]}" \
  -d '{
    "events": [
      {
        "type": "user.message",
        "content": [{ "type": "text", "text": "Summarize what the billing module does" }]
      }
    ]
  }'
```

**Step 3: listen to the session.** The path that ends in `/events/stream` delivers the session's events as server-sent events (SSE).

```bash
curl -N https://api.anthropic.com/v1/sessions/$SESSION_ID/events/stream \
  "${HEADERS[@]}"
```

**Step 4: read what arrives.** Every event takes two lines. The `event:` line names the type. The `data:` line holds JSON that repeats the `type` and adds an `id` beginning with `sevt_` and a `processed_at` value. A typical exchange shows `session.status_running` first, `agent.message` next and `session.status_idle` last.

**Step 5: pick out the answer.** The agent's words are in `agent.message`. Its `content` field is an array of blocks, the same shape that the question used, for example `[{"type":"text","text":"I'll review..."}]`. Read the `text` of each text block instead of treating `content` as a single string.